**Reply to a colleague: can our Claude Platform admin tool be written entirely with an SDK?**

Hi Tomás,

You asked whether the internal tool can use a Claude SDK throughout. One part of it cannot, so here is the layout.

Organization management on Claude Platform belongs to the Admin API. Its documentation has six parts: a guide, a reference, and pages on workspaces, the Rate Limits API, WIF administration and the legacy Usage & Cost Reports. Your tool touches three of them.

For the screens that manage members, invites and keys, begin with the guide at `https://platform.claude.com/docs/en/manage-claude/admin-api.md`. The Admin API handles all three. The guide also explains how Admin API authentication works and how to use the API from the SDKs and the CLI, which answers most of your question.

Your member list will need paging logic. Please take it from the Admin API reference at `https://platform.claude.com/docs/en/api/admin.md`, where pagination is specified together with the endpoint parameters and the responses. Docs URLs that end in `.md` return Markdown, so you can pull the reference into your terminal:

```bash
curl https://platform.claude.com/docs/en/api/admin.md
```

The exception is the spending screen as you drafted it. It relies on the `usage_report` and `cost_report` endpoints, and the SDKs leave those out, which makes them curl-only. They are also labeled legacy, and we should weigh that before building something new on them. Check `https://platform.claude.com/docs/en/manage-claude/usage-cost-api.md` first in any case, because it names the platforms that offer these reports, and ours has to be among them.

Send me the draft once the member screen pages correctly.

Ines